**Which setting makes the Anthropic Terraform provider log what it sends and receives? Ideally into a file.**

Use the `TF_LOG_PROVIDER` environment variable with the value `DEBUG`. That logs every request and response, and this command writes the log to `provider.log`:

```bash
TF_LOG_PROVIDER=DEBUG terraform apply 2> provider.log
```

Within the logged API requests and responses, the `anthropics/anthropic` provider redacts two things: its own credentials, and every field that the schema marks as sensitive. That redaction has limits. A secret can still turn up elsewhere, for example in a different field or in an error message, so read through the file before you pass it to anyone.